**Q: I heard version 0.4.0 of the Anthropic Terraform provider added plan warnings. They don't break pipelines that already pass, correct?**

A: Correct. Runs that passed before still pass. Version 0.4.0, released on 2026-12-18, made plans warn about changes that are easy to miss. A plan warns when a change:

- Turns off the Compliance API
- Exports prompts and responses from all workspaces
- May send prompts and responses to a new host
- Makes a telemetry destination cover every AWS Region
- Clears `enabled` on a Claude Tag channel or workspace
- Leaves a scheduled deployment with no budget